# Choosing a Claude Code setup for work at your own keyboard

Claude Code has two separate controls. A permission mode decides whether Claude asks you before it acts. The Bash sandbox and any outer isolation boundary decide what the action can reach after it starts running. Pick the mode by how closely you want to supervise, then add the isolation that setup calls for.

**The work is sensitive or the code is unfamiliar.** Use Manual mode, whose config value is `default`, and answer the permission prompts yourself. No isolation is needed.

```bash
claude --permission-mode default
```

**You want fewer prompts, but no classifier model reviewing actions.** Stay in Manual mode and add the built-in Bash sandbox in auto-allow mode. Start with `claude --permission-mode default`, run `/sandbox` in the session, and select auto-allow. The sandbox is available on macOS, Linux, and WSL2. Expect some commands to prompt anyway.

**You want Claude to look around before anything changes.** Plan mode fits, and it needs no isolation.

```bash
claude --permission-mode plan
```

**You want to step away and let the work proceed.** Auto mode hands the review of actions to a classifier model instead of you.

```bash
claude --permission-mode auto
```

Isolation isn't required for auto mode, although a sandbox or container gives you defense in depth. Two conditions can rule it out: the session must use a supported model, and your organization is able to turn auto mode off.

Of these four setups, only the second depends on an isolation layer, which is the built-in Bash sandbox.